"Critical errors" are one component of the acceptance criteria, the standards approvers use to judge an agent, in Anthropic's forward deployed engineering (FDE) playbook. The term refers to a short list of mistakes that the agent must never make or that must always be caught, agreed upon with risk and compliance. By sorting types of risk into tiers, the team can set a separate accuracy target for each risk tier.